**The Claude ecosystem for financial services**

The Claude ecosystem for financial services is the set of tools that Anthropic describes in its guide to Claude for the financial industry. According to that guide, the ecosystem spans four kinds of component: connectors, plugins, partner MCP (Model Context Protocol) apps, and ten pre-built agent roles. The guide describes this as serving front- and back-office work, and it directs firms that want to explore how Claude fits them to Claude for Financial Services or their Anthropic account team.